Before building a connector for a museum's collection database, a contractor asks Claude to read up on the protocol involved. The specification site has many pages, and she wonders where Claude should begin and which pages matter.

The mcp-builder skill in Anthropic's anthropics/skills repository tells Claude how to navigate the MCP (Model Context Protocol) specification. It starts with the sitemap to find relevant pages, then fetches specific pages with a `.md` suffix to get them in markdown format:

```
https://modelcontextprotocol.io/sitemap.xml
https://modelcontextprotocol.io/specification/draft.md
```

The second address is the skill's example of a page fetched with the suffix. The key pages to review cover the specification overview and architecture, the transport mechanisms (streamable HTTP and stdio), and the definitions of tools, resources and prompts.